Dana administers Slack for a nonprofit with about forty channels. She assumes that moving to the new shared Claude means visiting each channel one by one and flipping a setting, and she has blocked out an afternoon for it.

The move to Claude Tag starts in one place: `claude.ai/admin-settings/claude-tag`. If the workspace isn't paired with the Claude organization yet, Dana runs setup there. If it is already paired, it is already on Claude Tag. After pairing, channels and DMs from users with linked accounts answer with the New version by default, so she doesn't have to take any per-channel action to get started. She should still glance at **Claude's access > Channels** afterwards for anything marked **legacy Claude in Slack**. A Team plan organization with the single **Respond in channels** switch has nothing to migrate.